**`match.claims` and `match.condition` (Claude API federation rules)**

`match.claims` on a Claude API federation rule holds `{claim: value}` pairs that are matched exactly against top-level JWT claims, and it can match string-valued claims only. `match.condition` covers non-string claims and logic that the structural fields can't express. It is a CEL expression of up to 4096 characters that must evaluate to a boolean and may reference only the `claims` variable. A constant-true expression such as `true` is rejected with 400.

```json
"match": {
  "claims": {
    "event_name": "push",
    "ref": "refs/heads/main"
  }
}
```